# Troubleshooting `install-agent-sandbox.sh`

The script `install-agent-sandbox.sh` installs the Agent Sandbox controller that self-hosted Claude Managed Agents sandboxes need on Kubernetes clusters other than GKE. It requires `kubectl`, `curl`, `awk`, `mktemp`, `tr` and `sha256sum` or `shasum`.

**The manifest was refused.** The script accepts the downloaded release manifest only when its SHA-256 matches the recorded one. An accepted manifest is applied with the controller image pinned by digest, followed by a wait of up to three minutes for the controller to start.

**The script printed what it found and changed nothing.** The cluster already has a controller or its CustomResourceDefinitions. The script leaves these alone unless the controller's image names the recorded digest, and an image named only by tag does not qualify.

**The controller is in `ImagePullBackOff`.** If you passed `--image` with a copy in your own registry, check whether the copy has a different digest from the image that `--help` prints. Make the copy with `docker buildx imagetools create --tag COPY IMAGE`.

**The controller went back to `registry.k8s.io`.** A later run left out `--image`. Pass the same value on every run.

**The dry run before `--replace` printed messages.** This refers to the following command, which changes nothing:

```sh
kubectl --context CONTEXT apply --server-side --dry-run=server -f dry-run.yaml
```

A line starting `Warning: failed to migrate` is not a refusal. An error that the namespace was not found is expected after a first run that stopped part way. If the cluster does refuse an object, avoid `--replace`, because it would stop part way.